**`client.messages.stream()` in the Anthropic Python SDK**

`client.messages.stream()` streams a Claude API request and takes the place of `create()`, which is the one change needed to turn streaming on. It is used in a `with` block. Iterating over `stream.text_stream` yields each piece of text as it arrives, and `stream.get_final_message()` returns the finished message. Here `request` is a dictionary of the request's parameters.

```python
with client.messages.stream(**request) as stream:
    for text in stream.text_stream:
        print(text, end="", flush=True)  # show each piece as it arrives
    message = stream.get_final_message()
```